Major version 2 of the Anthropic Go SDK is the upgrade target for Go code that should send requests with Claude API version `2026-10-21`. Version 2.0.0 is the first to use that API version, and the module path is `github.com/anthropics/anthropic-sdk-go/v2`. Install it with `go get`:

```bash
go get github.com/anthropics/anthropic-sdk-go/v2
```

No release before 2.0.0 uses `2026-10-21`.